**How do I ask Anthropic's Compliance API for everything between 07:00 and 08:00 UTC on April 20, 2026?**

Send a GET request to the Activity Feed with the time bounds as URL-encoded query parameters. This pattern is called window polling. In cURL, `-G` puts the `--data-urlencode` values into the query string:

```bash
curl --fail-with-body -sS -G \
  "https://api.anthropic.com/v1/compliance/activities" \
  -H "x-api-key: $ANTHROPIC_COMPLIANCE_ACCESS_KEY" \
  -H "anthropic-version: 2026-10-21" \
  --data-urlencode "created_at.gte=2026-04-20T07:00:00Z" \
  --data-urlencode "created_at.lt=2026-04-20T08:00:00Z" \
  --data-urlencode "limit=5000"
```

`created_at.gte` is the lower bound, `created_at.lt` is the upper bound, and 5,000 is the largest page size. Run the request only once the `created_at.lt` time is at least 1 minute in the past, so that every activity in the window is already queryable. The key needs the `read:compliance_activities` scope.